**I made my breakout rooms with the Zoom Windows Meeting SDK and they won't start. I get error 6. A teammate once hit 100 too. What do those numbers mean?**

Error code 6 is `BOControllerError_NO_ONE_HAS_BEEN_ASSIGNED`. It means the breakout rooms cannot start because no users are assigned to them. In the Zoom plugin's breakout rooms example, users are preassigned before the rooms start with `AssignUserToBO(userId, roomId)` on `IBOCreator`, the Creator role interface that creates and configures rooms. Your teammate's code 100 is `BOControllerError_UNKNOWN`, which is an unknown error and does not name a specific cause.